Since `always_ask` is the default for MCP tools, the Allow/Deny approval gate in the assistant-ui × Claude Managed Agents quickstart covers them without additional work. A developer who wants the spreadsheet analyst to use MCP tools adds an `mcp_servers` entry plus an `mcp_toolset`, and the same gate appears for those tools. The quickstart's CLAUDE.md lists this option as the MCP connector extension.